**Is there a Claude API call that shows how many tokens our whole organization used last month?**

Yes, that's Get Token Usage By Dimension: `GET /v1/organizations/analytics/usage`. You give it a date range and it reports your organization's token usage, broken out by whichever dimensions you ask for, such as model or workspace. The figures cover all usage, including usage that can't be attributed to a seat user.

Call it with an API key that has the `read:analytics` scope, or with an Admin API key. The endpoint is in beta. Organizations with HIPAA readiness enabled can't use it, and their requests come back as a 400 error.

```
GET /v1/organizations/analytics/usage?starting_at=2026-03-01T00:00:00Z&ending_at=2026-04-01T00:00:00Z&group_by[]=model
```